**Team memo: wording the failure messages Claude reads**

Our agents run on several Anthropic SDKs. Where an SDK has the beta tool runner, the helper that automates the tool-use loop, a failing tool is reported to Claude as a tool result with `is_error: true`. We want those reports to be readable, for example "Rate service unavailable". The place to write them depends on the language.

**Go.** An error returned from a handler is converted by the runner internally, and intercepting it before it is sent is not currently supported. To choose the wording, catch the error in the handler and return a result in place of the error.

**Java.** The same limit applies. Any exception thrown from a tool's function is caught and converted automatically. Catch it inside the function and return your own content.

**C#.** The runner exposes no hook for inspecting the result, but the tool can throw `BetaToolError`, which becomes an `is_error: true` result carrying the content you supply. In the tool's `Run` delegate, put the external call in a `try` block and follow it with:

```csharp
catch (HttpRequestException ex)
{
    throw new BetaToolError($"Rate service unavailable: {ex.Message}");
}
```

Add a log statement above the `throw` when the failure needs inspection before Claude sees it.

**PHP.** Exceptions escaping a tool's `run` closure are caught and forwarded to Claude with `is_error: true` automatically. The runner does not currently expose tool results before they are appended, so inspecting or replacing the error content means adopting the manual `pushMessages()` pattern.

**Rust.** The SDK has no tool runner at all. Services in Rust use the manual tool-use loop, in which the application handles tool calls, tool results and their errors itself.